**Could someone give me a short runbook for rescuing a schedule whose agent points at an archived subagent? Ideally one that also covers model retirements.**

The same three steps handle both cases for a scheduled deployment in Claude Managed Agents (beta):

1. Fix the agent. For an archived subagent, update the agent to remove or replace it. For a retiring or retired model, make the agent changes that the retirement calls for.
2. Update the deployment and pass the same agent ID again in `agent` (`Agent` in the C# and Go SDKs). This moves it to the agent's latest version. A deployment otherwise keeps the version it already runs, even after the agent changes.
3. Unpause the deployment if it is paused. In the Python SDK:

```python
client.beta.deployments.unpause(deployment.id)
```